**Q: Sanity check from someone who has written plenty of IAM: if a principal can't call any write route under `/v1/memory_stores` on Claude Platform on AWS, is a store's content safe from it?**

Not entirely. Four denies in the `aws-external-anthropic` namespace close the direct routes: `CreateMemoryStore` (`POST /v1/memory_stores`), `UpdateMemoryStore` (store updates, memory writes and version redaction), `ArchiveMemoryStore` (`POST /v1/memory_stores/{id}/archive`) and `DeleteMemoryStore` (`DELETE /v1/memory_stores/{id}`). An indirect path runs through sessions. A principal that holds `CreateSession`, the action for `POST /v1/sessions`, can still attach the store to a session with `read_write` access, which is the default. The agent in that session can then write to the store. Check whether the principal has `CreateSession` when you judge its reach.